**Chat SDK quickstart as a base for messaging platforms**

The Chat SDK quickstart ships as a browser chat, but its handler is not limited to the browser. Built with Vercel's Chat SDK on top of Claude Managed Agents (beta), the app can be moved to Slack, Teams, Discord or WhatsApp by swapping the Chat SDK adapter while keeping the same handler. The code is in the `managed-agents/chat-sdk` directory of the `anthropics/claude-quickstarts` GitHub repository.